On a fresh notebook kernel, a data analyst named Tomasz tries to import the Anthropic LLM class and a Hugging Face embedding class for a LlamaIndex agent. He installed only the core library, and he isn't sure what else the setup calls for.

The Claude Cookbook's LlamaIndex ReAct agent tutorial, published in March 2024, installs three Python packages before writing any agent code:

```python
%pip install llama-index
%pip install llama-index-llms-anthropic
%pip install llama-index-embeddings-huggingface
```

Each has its own job. `llama-index` is the framework itself. `llama-index-llms-anthropic` lets LlamaIndex use Claude as its language model. `llama-index-embeddings-huggingface` supplies the embedding model used in that tutorial. Tomasz has the first package, so the remaining two lines complete the tutorial's install list and cover the two classes he wanted to import.